**Where does a thumbs down in Claude actually go?**

*Question:* When people at my company click thumbs down on a Claude chat, I figured it was an internal thing for our admins. We're on Enterprise. Who is it really for?

*Answer:* The recipient is Anthropic. On Claude Team and Enterprise plans, thumbs up / thumbs down is the way members of an organization submit feedback to Anthropic. Your organization does have a say in whether that happens: its Primary Owner or an Owner can manage members' ability to submit this feedback by using the toggle for the "Rate chats" setting. For details on how Anthropic collects, uses, and stores the feedback data, read the Privacy Center article "How long do you store my organization's data?"